**Q: Implementing an MCP server against the 2026-07-28 spec. Where exactly does `nextCursor` go, at the top level next to `id` or somewhere else?**

It goes inside `result`, alongside the page of items. In Model Context Protocol (MCP) specification version 2026-07-28, an example paginated list response looks like this, with the resource entries elided:

```json
{
  "jsonrpc": "2.0",
  "id": "123",
  "result": {
    "resultType": "complete",
    "resources": [...],
    "nextCursor": "eyJwYWdlIjogM30=",
    "ttlMs": 300000,
    "cacheScope": "public"
  }
}
```

Here `resources` holds the current page of results, and `nextCursor` is the opaque token that the client sends back to get the next page. The field is optional, and your server includes it if more results exist.